An auto-parts wholesaler has an agent checking fitment for thousands of parts. Its workers call the company's own vehicle database, and the client answers those calls only once the session says that it needs input. Throughput collapses because that signal rarely comes.

The workers are the threads of a dynamic workflow run in Claude Managed Agents (beta). Their custom tool calls, tool confirmations and sandbox tool calls on a self-hosted sandbox all appear on the primary thread's stream, which is the session-level event stream.

While the run's other threads are working, the session stays `running` and sends no `session.status_idle`, so a `requires_action` idle is the wrong trigger. Act on the tool-use event itself as it arrives: `agent.tool_use`, `agent.mcp_tool_use` or `agent.custom_tool_use`. For the vehicle database, the client should run the lookup as soon as it sees `agent.custom_tool_use`.